**Client ID and Client Secret for Zoom OAuth apps**

The Client ID and the Client Secret are the two credentials of a Zoom OAuth app, according to the Marketplace reference in the Zoom plugin, a partner-built Claude plugin in Anthropic's `knowledge-work-plugins` repository. The Client ID is a public identifier. The Client Secret is handled differently: the reference's instruction for it is "Keep secret, server-side only."